Capturing established practices for consistent work with Claude is an approach that extends beyond legal contract review. Marketing teams can document their brand voice, finance teams can capture their reporting standards, and research teams can codify their methodology. The resulting output supports consistent AI-assisted work in any domain that has established practices.